Red Team Access in Anthropic's Cyber Verification Program (CVP) asks in-house red teams for security program proof: the latest annual report's cybersecurity section, a current ISO/IEC 27001 certificate or SOC 2 Type II report, or a paid bug bounty program running at least 12 months. Also required are the team's name, lead, and approximate headcount, confirmation that someone with authority over the systems authorizes each test in advance, and one of offensive security certifications (such as OSCP, GPEN, or CREST Registered Tester), public work, or a redacted internal test report. Critical infrastructure operators add their sector registry listing and can use a sector security obligation as proof.